MCP, short for Model Context Protocol, can enable AI models to create 3D designs on Blender and then print them out using a 3D printer. This use involves two external systems, Blender for the design and the printer for the physical object. MCP is the open-source standard for connecting AI applications to external systems like these.